A data feed that has stopped updating can look calm, so the timestamp of its latest point should be the first thing read, and a stall should be reported as a finding rather than passed off as "looks fine". In the same spirit, a change blamed for a problem should be called the live cause only once the symptom is confirmed to be ongoing. The full rules, "Confirm evidence is current before citing it" and "A blame verdict names what started it, not what is happening now", sit under "Digging deeper" in the `incident-investigate` skill of Anthropic's claude-tag-oncall plugin, whose checklist summarises them.